# Design Note: Treating Session History as the Recovery Record

A C# client for Claude Managed Agents (beta) loses its live view when an event stream drops. The session's event history lets it rebuild that view, provided it follows a few rules.

**Acquisition order.** With `events` standing for `client.Beta.Sessions.Events`, recovery begins with `events.WithRawResponse.StreamStreaming(session.ID)`. Next comes `(await client.Beta.Sessions.Retrieve(session.ID)).Status`, and last the history from `(await events.List(session.ID)).Paginate()`. `WithRawResponse` matters here, since plain `StreamStreaming` makes no connection until reading starts.

**Shared types.** Each history item exposes `.Value` with the types that live events use, such as `BetaManagedAgentsUserCustomToolResultEvent`. No second set of event types has to be learned for recovery.

**Unprocessed events.** While computing which calls still need an answer, the client disregards events where `ProcessedAt` is missing. It also refrains from marking them handled, so they aren't filtered out when it later skips known event IDs on the stream.

**What history cannot show.** A custom tool call, which the client runs itself, appears to be waiting whenever the session has no result for it. That covers calls never started, and also calls that ran but whose result failed to send. Since starting a call twice is forbidden, the client needs a record of its own:

| Moment | Write to storage that outlives the client |
|---|---|
| Before the tool starts | The call's ID |
| Before the result is sent | The tool's output |

On recovery, a waiting call found in this record is answered without being run. The client sends the stored output again, or reports an error result stating that the outcome is unknown. This record should exist before reconnect logic is added.